A pottery studio owner is planning a newsletter. She wants readers to book a class, browse the shop and follow her online, and she hopes to add a photo of new mugs. She also worries that it will read like a form letter.

The canva-creator skill in Anthropic's small-business plugin sets three rules for this. Claude uses the same tone markers for email as for the social copy, because owners want their emails to sound like them and not like a templated newsletter. Each email carries one CTA (call to action): Claude picks the most important action and leads with it, so only one of her three goals becomes the ask. The text makes no image references such as "see image above." If she wants the mug photo, she adds it in her own email tool.